Anthropic's case study of AppFolio, a real estate software company that uses Claude in Amazon Bedrock, reported four results. Adoption rates tripled because of Claude 3 Haiku's faster response times. Property managers saved an average of 11 hours weekly on communications. AppFolio processed over half a million AI-suggested responses. Message response time fell by an average of 26 seconds.